**The Async Multi-Agent Orchestration cookbook**

The Async Multi-Agent Orchestration cookbook is the multi-agent variant to try after the Claude Cookbook's agentic search notebook. That notebook builds a single-agent loop on the Messages API, in which one agent searches, reads and cross-references until it answers. The orchestration cookbook shows how an N-agent team, several agents working together, can exceed the single-agent loop's accuracy while also answering at lower latency.